Looking for a connection ID to revoke after a person signs in with Claude leads nowhere, because the token response in this beta feature has no `connection_id` field and the sign-in has no user profile. The app names what it wants revoked by passing the token itself in the `token` parameter. Public clients, which authenticate without a client assertion, add `client_id` to that parameter and send nothing more.